Calling Claude Opus 5.5 through Amazon Bedrock requires knowing which of two Bedrock listings the application uses, because each has its own model ID. For Amazon Bedrock (bedrock-runtime), the identifier starts with `global.` and reads `global.anthropic.claude-opus-5-5`. For the listing named simply Amazon Bedrock, that leading part is absent and the identifier is `anthropic.claude-opus-5-5`.